HumanLayer's core insight came from Dexter Horthy's work building autonomous AI agents to manage SQL warehouses. He noticed that companies weren't comfortable giving AI applications unsupervised access to sensitive operations, such as dropping database tables. As Anthropic's November 2025 profile of the Y Combinator startup describes it, the lesson was that the most useful functions in software are often also the riskiest, especially for non-deterministic systems powered by large language models (LLMs).